An attempt to create workspace number 1,001 in a Claude Platform organization fails if the default cap is in effect and 1,000 counted workspaces already exist (archived ones and the default workspace are not counted). An organization whose plans call for more than its cap allows should ask its account team. The failed creation is recognizable by its `400` status and by its message text, `Workspace limit reached`.